`bucket_width` is an optional query parameter on `GET /v1/organizations/cost_report`, the legacy Claude API endpoint that reports an organization's costs. It sets the time granularity of the response data, meaning the span that each time bucket covers. The only value it accepts is `"1d"`, which is also its default, so sending it and omitting it both give daily buckets.

```bash
curl -G https://api.anthropic.com/v1/organizations/cost_report \
    -H 'anthropic-version: 2026-10-21' \
    -H "Authorization: Bearer $ANTHROPIC_API_KEY" \
    -d 'starting_at=2025-08-01T00:00:00Z' \
    -d 'bucket_width=1d'
```